**Q: I'm adding retry logic to a Claude Code mod. Which messages tell me a call never ran and is worth trying again?**

Look for two strings in the call's result or error, and keep the call's arguments for a later retry when either appears:

- `the session was stopped and nobody has sent input since` means the call was refused. The user stopped a running turn and hasn't sent input yet.
- `was removed from the queue before it ran` means the prompt or command was dropped. It left the queue without running, for example because the user stopped the turn.

With `reason` holding the result's reason or the error's message, the test for a prompt looks like this:

```javascript
if (reason.includes('the session was stopped and nobody has sent input since') ||
    reason.includes('was removed from the queue before it ran')) {
  pendingText = text
}
```

Retry from a `turn.complete` hook.